For a developer enhancing an MCP integration with a skill (a folder of instructions for Claude), the recommended reading is "Skills + MCP" together with category 3. For someone building a standalone skill, it is Fundamentals, Planning and Design, and categories 1-2. The technical requirements do not differ between the two routes. These are the two paths that Anthropic lays out in the introduction to its "Complete Guide to Building Skills for Claude."